**Can someone sketch the outer shape of a hand-written loop for Claude's async tools?** *The SDK's tool runner doesn't support them, so I have to call the Messages API myself.*

Anthropic's async tool loop tutorial uses a plain `while True` loop. Async tools are tools whose slow calls run in the background and report their final result later. In the Python version, every pass sends the whole conversation to `claude-opus-5-6`, prints Claude's `text` blocks, checks `stop_reason`, and gathers the `tool_use` blocks:

```python
while True:
    response = client.messages.create(
        model="claude-opus-5-6",
        max_tokens=1024,
        tools=tools,
        messages=messages,
    )
    for block in response.content:
        if block.type == "text":
            print(block.text)
    if response.stop_reason not in ("tool_use", "end_turn"):
        print(f"Claude stopped early: {response.stop_reason}")
        return
    calls = [block for block in response.content if block.type == "tool_use"]
```

This code sits inside a function, so `return` ends the loop. The `calls` list then decides whether to start work, answer calls or wait.